A developer building a language-tutoring app notices that by the fortieth exchange of a lesson, every request to Claude carries the entire lesson transcript just to add one new sentence from the student. She wants the server to remember the lesson so far.

Message threads, a beta feature of the Claude Messages API, do this. The API keeps the conversation on the server for a short time, and each later request sends only the new messages. No new endpoint is involved: she keeps calling `POST /v1/messages` and adds one request field, `thread`. The first request of a lesson includes:

```json
"thread": {"type": "create"}
```

The response is the usual message, so the code that reads Claude's replies stays as it is. Each request of the thread also needs the beta header `message-threads-2026-08-12`. Because the storage is short-lived, the app still keeps its own copy of the lesson.